The maintainer of a small open-source library has Claude Code run her test suite many times a day, and each run leaves hundreds of lines in the conversation that are resent on every later turn. She wants quieter runs by default.

Lydia Hallie's article "Maximizing the value of your Claude Code sessions" notes that Claude will often take care of this with flags and `tail`. For those who would rather not leave it to Claude, the docs include a small hook that rewrites noisy commands before they run, so only the lines that matter come back.

The article also recommends putting the two or three commands used all day in `CLAUDE.md`, the instructions file loaded at startup, with quiet flags included. Its example for running a single test file is:

```
npx vitest run <file> --reporter=dot
```

The addition saves a turn and a few hundred lines of output in every later session.